**Four ways a phone can appear to an AI security server**

A person holding a phone can produce at least four different labels in Inference hooks (Claude Enterprise only):

- An app on the phone can show `"mobile"`.
- The same app can show `null` or no value.
- A page in the phone's browser shows `"web"`.
- Controlling a session on a computer can show that computer's value, `"cli"` for example.

All are values of `source.client`, so testing it for `"mobile"` catches only the first case.